Live translation, the Claude feature that translates an in-person conversation on one shared phone, is currently in beta. Three plans include it: Pro, Max, and Ultra. It runs in two apps, Claude for iOS and Claude for Android, and on iOS it is limited to the iPhone. A person on one of those plans opens Claude on the phone, starts a chat, and asks Claude to translate in order to begin.